**Q: Just checking my understanding before I plan this out. If I build a web app on Bubble and also want iPhone and Android versions, they all run off the same backend, correct?**

Correct. For apps built on Bubble, the web app, the iOS app and the Android app share one backend. Bubble states this in its plugin listing in the Claude marketplace, which covers building web and native mobile apps from Claude with the Bubble MCP (beta), the connection that lets Claude work in your Bubble account. Because the app runs on Bubble, the listing adds, you have no separate database, login system or host to set up.